**As a front-end developer, I'd like to know what markup and CSS `/build-dashboard` generates before I hand it a job.**

The `/build-dashboard` skill in Anthropic's Data Analyst plugin (anthropics/knowledge-work-plugins) has Claude generate a single self-contained HTML file. Structurally it uses semantic HTML5 with a responsive grid built on CSS Grid or Flexbox. It contains filter controls (dropdowns, date pickers, toggles), KPI cards with values and labels, chart containers and a data table with sortable headers.

For styling, the skill calls for a card-based layout with subtle shadows and a color scheme of clean whites and grays, with accent colors for data. Typography relies on system fonts for fast loading. The design is responsive across different screen sizes, and the file includes print-friendly styles.